Nadia runs IT support at a logistics firm and wants a small bot in Zoom's Team Chat. She wants the least complicated way to get it authorized.

The OAuth flows guide in the Zoom plugin for Claude, part of Anthropic's knowledge-work-plugins repository, names Client Authorization, also called the Chatbot flow, as the simplest Zoom OAuth flow. Her backend posts its Client ID and Client Secret to the token URL and receives a token:

```
POST /oauth/token
grant_type=client_credentials
Authorization: Basic {CLIENT_ID:CLIENT_SECRET}
```

The full address is `https://zoom.us/oauth/token`. The guide lists limits along with the simplicity. The flow covers Team Chat bot operations only, and its scope is primarily `imchat:bot`. Zoom issues no refresh token in this flow, so when the 1-hour access token expires, Nadia's code has to request a new one.